**Is there a separate toggle for Claude Tag in Slack Connect channels? I only want to open it up to our guests.**

The guest setting covers both cases. `How should Claude work in channels with guests` also determines whether Claude Tag answers in Slack Connect channels, the ones your workspace shares with another company. If you open a scope to guests by choosing `Channel only` or `Full access`, Claude Tag will answer in that scope's Slack Connect channels as well. Under `Restrict`, which is the default, it stays silent in them. So before changing the setting for a workspace, look at which Slack Connect channels sit under it, since they are affected by the same choice.